Retrying seemed like the obvious fix for a crossword-construction tool on Claude Fable 5.2. After it shortened an early message and got a 400 error, it sent the identical request again, on the theory that the second attempt would now match the first. The retry failed as well.

The Claude API doesn't compare a request with the one before it. Models with preserved thinking, including Claude Fable 5.2, record a fingerprint of each thinking block's prefix (`system`, `tools`, and every earlier message) in the block's `signature` at the moment Claude produces it. The prefix check takes what precedes the block in the current request and compares it with that record. Each block has its own record, and the last request plays no part.

The blocks stay invalid for as long as the shortened message is in place, so the tool needs to send the original text again.